**Hard questions get shallow answers, easy ones feel expensive. Which knob controls how much Claude reasons?**

Effort is the setting to adjust. On the Claude API, effort governs both how readily Claude starts thinking (the reasoning it does before answering) and how deep that thinking goes.

Move it in the direction of your problem. Shallow answers call for higher effort. If routine requests are costing too much or taking too long, bring effort down.

When the problem is a single turn, there is another route. For one unusually hard question, or one routine question, steer Claude's thinking through the wording of the prompt for that turn.